**Q: I'm an HR business partner and just got access to the employment-legal plugin from anthropics/claude-for-legal. How do I ask it something like whether a role gets overtime? Is there a particular command?**

Use the plugin's wage-hour-qa skill. It is invoked as `/wage-hour-qa` and takes your question as its argument:

```
/wage-hour-qa [question]
```

The skill's description says it is meant for any employment law question a user asks. It also lists phrasings that should bring it into play: "what's the rule in [state]", "is this exempt", "do we have to pay overtime for", and "can we classify this as". An overtime question like yours matches that third phrase directly.